**What did Claude Code 2.1.234 tighten on Windows path handling, and did it change anything about my email address?**

On paths, five kinds of file access began rejecting Windows NT-namespace paths, the ones that start with `\??\`: remote file reads, session restore, CLAUDE.md includes, workflow scripts and file uploads. Anthropic's changelog lists this as a security change that hardens the remaining pre-approval file accesses against the NTLM credential-leak vector.

On email, 2.1.234 added an instruction. Claude Code now tells Claude that your account email is only for identifying you, and that it should not be sent to unrelated services unless you ask for that.